# Decision guide: which action quiets a Claude Code project?

A project in Claude Code (public beta) runs tasks as threads, either as cloud sessions or on a member's computer. When a project is idle, it uses your plan only if something wakes it, for example a scheduled task, a watched pull request, or a thread waiting on a usage limit. Match the action to the activity that you want to end.

**A finished thread keeps waking up on its pull request.** An idle thread that watches a pull request starts using the plan again whenever CI fails or a reviewer comments. Ask in that thread for it to stop watching the pull request.

**You manage a Team or Enterprise organization and want scheduled work in projects to stop.** While **Project coordinator** is off at **Organization settings > Projects**, cloud scheduled tasks in a project skip their runs. The setting turns Projects off for the organization, so members also can't send messages or start threads.

**The setting is off, but cloud threads are still working.** This is expected, because turning off **Project coordinator** doesn't interrupt a thread that is already running. Members pause their projects to stop these threads, and they resume the projects after the setting is turned back on.

**The setting is off, but a thread on someone's computer is still working.** That member quits whichever tool connected the folder: the desktop app or `claude remote-control`.